**`error.details.error_code` in Create Federation Issuer failures**

`error.details.error_code` is the place in the response body where the Claude API's Create Federation Issuer endpoint reports an endpoint-specific error code. The endpoint, `POST /v1/organizations/federation_issuers`, registers an OIDC issuer for workload identity federation. If a request fails with `sandbox_egress_restricted`, which is sent with HTTP status 403, that string is the value of `error_code`, nested inside `details`, which is nested inside `error`.